**Audit checklist: reading a Haiku coding transcript for advisor timing**

Use this list on logs from a Claude Haiku 4.5 executor that has the advisor tool (beta, `advisor-tool-2026-03-01`) and Anthropic's alternative system prompt block for coding workloads. The executor is the model doing the task; the advisor is the stronger model it consults. Each item checks the transcript against what the block instructs.

- [ ] **The first consult follows orientation.** Locating files or fetching a source comes first. The call should then appear before any writing, before the executor settles on an interpretation, and before it builds on an assumption. The block's reasoning is that most of the advisor's value arrives on this first call, while the approach is still open.
- [ ] **No state change precedes a consult.** Find the task's earliest `write_file`, `edit_file`, or state-changing bash call. An advisor call must come before it, either in that turn or in a previous one. `ls`, `cat`, `grep` and `find` do not count as state-changing. An easy task or a single-line edit earns no exemption.
- [ ] **Longer tasks show at least two calls.** Anything beyond a few steps needs one before the approach is fixed and another before the work is declared done.
- [ ] **Trouble produced a call.** Look for repeating errors, an approach that is not converging, results that don't fit, or a planned change of approach.
- [ ] **The deliverable was saved before the closing call.** The file write, saved result or commit should sit above the final consult in the log. An advisor call takes time, and if the session ends during it, unwritten work is lost while durable work persists.

Do not flag a short reactive task for lacking repeated consults. When the tool output just read dictates the next step, the block does not ask for them.